On Monday, Claude in the support team's Slack channel stops being able to reach the ticket system. Wei, who maintains the proxy, changed nothing. A workspace admin, it turns out, deleted the channel over the weekend and created it again under the same name.

Wei's proxy is a Claude Tag gateway, a service run between Claude and internal systems, and it accepts only an explicit list of agent subjects. An agent is Claude's identity in one Slack channel, and its ID changes when the channel is deleted and recreated, so the listed subject is out of date. Wei copies the channel's current subject from its **Advanced** tab and updates the list.

A channel's agent ID can also change when the channel is shared with another workspace in your Enterprise Grid, or stops being shared. If the ID changes, the list needs the same update.